`tracestate` needs to be on the allowed list of any MCP server or model gateway that rejects unknown headers, if your self-hosted Claude Managed Agents server runs 0.20.0 and exports traces. Under those conditions the server takes the caller's `tracestate` header and forwards it along with `traceparent`. This handling differs from release 0.18.0, so check it as part of that upgrade.